`tool_use_limit_reached_error` ends a turn in self-hosted Claude Managed Agents, and sending a `user.message` to the session lets the work continue. A client can send that message automatically, but doing so carries a cost risk: the session can then spend an unlimited amount. Set a session budget whenever your client continues on its own after this error.